A general counsel reviewing drafts from several people wants each one to read as if it came from the same desk.

The brief-section-drafter skill in Anthropic's claude-for-legal GitHub repository matches house style, read from the litigation-legal plugin's `CLAUDE.md`, on four points.

- **Citation format:** Bluebook, ALWD or local, matched exactly, with signals, pincites and parentheticals per house practice and confirmed against the local rule.
- **Structure:** how the firm organizes arguments, such as CRAC, topic sentences first, or headings that argue versus headings that describe.
- **Tone:** aggressive ("Defendants' argument is meritless") or measured ("The evidence does not support Defendants' position"), matching the seed brief.
- **Length:** per the local rule or standing order.

If the general counsel's seed brief is measured, the skill tells Claude to draft in that tone, while citation format and length are still checked against the court's rules.